Kwame's Claude Code add-on launches his game studio's asset build and displays the log. Short builds work. Long ones stop after half a minute, and very noisy ones show only part of their output.

His add-on is a mod, a plugin with event hooks, and it starts the build with the mods API method `$.process.run`. Two limits apply:

- The timeout is 30 seconds by default and 10 minutes at most.
- `stdout` and `stderr` are capped at 4 MiB each.

When a stream was cut, `isStdoutTruncated` or `isStderrTruncated` is `true`. Kwame should raise the timeout for builds that need longer, and check both flags so that his panel can say the log is incomplete. A build that runs past 10 minutes does not fit in a single `$.process.run` call.